Who holds a company's equity is summarized in a few figures on the Investment Banking / M&A tear sheet from S&P Global's tear-sheet skill: three to five leading institutional holders ranked by percentage owned, one aggregate insider percentage, and, where a private equity firm is the backer, its name, year of acquisition and stake. All of this depends on what the tools return, and the skill prefers dropping the block completely to filling it with placeholders. In the `ib-ma.md` file of anthropics/financial-services, the block is named Ownership Snapshot.